Severance serves as the consideration for a release, so an employer paying severance usually requires one. That reasoning sits behind three questions in a termination review: is severance being offered, is it per formula or discretionary, and is a release required? Claude answers them against the standard severance practice in the plugin's configuration file, as Step 4 ("Severance and release") of `/termination-review` in the employment-legal plugin of Anthropic's claude-for-legal repository directs.